A payroll startup wants a second pair of eyes whenever someone decides the company can live without meeting a security control in its Claude organization. Today that depends on the person remembering to post in a chat channel.

Such a decision appears in Security posture as an attestation with the status `accepted_risk`, and the Compliance API Activity Feed records it. With those activities stored in a security information and event management (SIEM) system, this sample rule alerts so that a second person can review the decision:

```sql
type == "org_security_control_attestation_updated"
AND status == "accepted_risk"
AND actor.type != "system_actor"
```

The query is in no particular language and needs translating for the startup's SIEM. Its last line drops automatic changes, which keep the `status` without being an acceptance. The rule runs over activities stored since its last completed run.